Priya, a backend developer, is writing an automated test for her Claude Code mod. Halfway through the test body she realizes she needs one more fake answer, adds it right there, and the run throws `on("ui.render") after the test first called $`.

The fix is the order of the lines. A test run with `claude plugin test` receives two arguments. `$` acts as Claude Code and fires events through the mod's hooks. `on` registers stubs, which are hooks that answer in Claude Code's place. Every stub must be registered before the test's first call on `$`, and calling `on` after that throws an error like the one Priya saw. She moves all of her `on` lines to the top of the TypeScript test:

```typescript
import { test } from 'claude-code/testing'

test('stubs come first', async ($, on) => {
  on('tool.call', () => ({ result: 'ok' }))
  on('ui.render', () => ({ type: 'Text', props: {}, children: ['drawn by Claude Code'] }))

  await $.tool.call({ tool: 'Bash', command: 'ls' })
})
```